`/etc/mcp-gateway/config.yaml` is the path at which the `mcp-proxy` container gets its configuration in the MCP tunnels quickstart on Claude Platform (research preview). It is a read-only mount of the host file `./config/mcp-proxy.yaml`. The container's image is pinned by sha256 digest:

```yaml
mcp-proxy:
  image: us-docker.pkg.dev/anthropic-public-registry/images/mcp-proxy@sha256:d243d30642d39857a0579e465cb3b9bf3ae7c1141e83143bb6856777a31467a5
  volumes:
    - ./config/mcp-proxy.yaml:/etc/mcp-gateway/config.yaml:ro
    - ./data:/data:ro
```

The `:ro` suffix on each volume marks it as read-only.